**Show me both calls together, agent then session, for Claude Managed Agents in TypeScript. My `environment` object already exists.**

With `client` as an `Anthropic` instance from `@anthropic-ai/sdk`:

```typescript
const agent = await client.beta.agents.create({
  name: "Coding Assistant",
  model: "claude-opus-5-6",
  tools: [
    {
      type: "agent_toolset_20260401",
      default_config: { enabled: true, permission_policy: { type: "auto" } },
      configs: [
        { name: "web_fetch", enabled: false },
        { name: "web_search", enabled: false },
      ],
    },
  ],
});

const session = await client.beta.sessions.create({
  agent: { type: "agent", id: agent.id, version: agent.version },
  environment_id: environment.id,
  async_tools: { type: "enabled" },
});
```

Two cautions come with this code. The `auto` permission policy means that a tool call can pause for approval; when nobody is watching the run, answer `deny`, and never answer `allow` to every paused call. In production, the `agents.create` half runs during setup, and only the `sessions.create` half runs per request, using the stored agent ID. Both web tools are switched off here, which suits any job that doesn't need the web.